`claude plugin validate` in Claude Code prints three things: the file it validated, any errors and warnings along with their paths, and a verdict line. The exit code follows that verdict. A `0` accompanies either `Validation passed` or `Validation passed with warnings`, and it means the manifest loads. When the run includes `--strict`, the flag that treats warnings as errors, a `0` also means that no warnings were found.